**Q: For segment "% of Total," the S&P Global tear-sheet skill divides each segment by the sum of all segments, doesn't it?**

No. Data Integrity Rule 8 of the tear-sheet skill, in the S&P Global plugin of anthropics/financial-services, has Claude divide each segment's revenue by consolidated total revenue as reported on the income statement, not by the sum of segment revenues. The skill explains that the sum of segments often exceeds consolidated revenue because of intersegment eliminations. Using consolidated revenue keeps the percentages aligned with the total revenue figure shown elsewhere in the tear sheet.